Priya leads a small engineering team at a logistics company. Her team wants an AI agent in production, and their plan is full of work that comes before the agent itself: setting up secure infrastructure, keeping track of state, deciding what the agent is permitted to do, and rewriting the agent loop whenever a new model ships. She asks whether a platform can take that work off her hands.

Anthropic's description of its Code w/ Claude 2026 session "How to get to production faster with Claude Managed Agents" addresses this. It says building agents used to mean spending development cycles on secure infrastructure, state management, permissioning, and reworking agent loops for every model upgrade, and that Managed Agents, on the Claude Platform, now handles that layer. By that account, each item on Priya's list falls within the layer that Managed Agents takes over.